To push a current Claude model toward flowing paragraphs, you can ask it to place its prose inside a tag whose name describes that style, as in "Write the prose sections of your response in <smoothly_flowing_prose_paragraphs> tags." A tag used this way is called an XML format indicator. It sits alongside other formatting methods, such as stating what Claude should do instead of what it should avoid.